**Q: I'm new to IT at a Claude Enterprise organization with the HIPAA configuration applied, and I'm writing our offboarding checklist. What step actually gets every bit of Claude Code session data off a departing developer's machine?**

Wiping the computer with your organization's device management tool is the step that removes all of it. The HIPAA configuration is a Claude Enterprise setting for organizations that handle protected health information under a Business Associate Agreement with Anthropic, and securing and deleting locally stored session data is your organization's responsibility.

Two steps that look sufficient aren't: removing the developer's seat or account leaves the computer's files untouched, and `/logout` leaves session data in place as well. A wipe addresses data on the computer only. Cloud sessions live on Anthropic's servers, and Remote Control transcripts are kept both there and on the computer.